A `fallback` block is the signal to clear displayed text when auto-resume (`BetaAutoResumeMiddleware`, beta) is on in the Anthropic Ruby SDK. In that setup a fallback model starts the text again instead of continuing it, so text before the block can be repeated after it. When the block arrives, clear the reply's displayed text since the last tool result, and send the history back unchanged. `stream.text` does not include the block, so read the stream's events instead.

```ruby
stream.each do |event|
  # watch events for the fallback block
end
```